**Renaming a user profile**

To give a Claude API user profile a different name, send the new text to the beta Update User Profile endpoint at `POST /v1/user_profiles/{user_profile_id}`, and it takes over from the stored one. The text has to be between 1 and 255 characters, so an empty string falls below the minimum. The body field is `name`, which is also typed to allow null. Updates that skip this field do not touch the existing name.

```json
{
  "name": "Example Company"
}
```